Fast and slow tools are handled differently in an agent built on the Claude Messages API with async tools. A tool that returns quickly runs inline, and its final result goes back as usual. One that needs minutes, such as a test suite, is launched in the background, for example on a Python `ThreadPoolExecutor`, and tracked by its `tool_use` id so that the outcome can be matched to the call later. The application replies without waiting for it. That immediate reply carries `"status": "running"`:

```python
{"type": "tool_result", "tool_use_id": tool_use_id,
 "content": "Started the tests of api. They are still running.",
 "status": "running"}
```